**Q: Can the header block at the top of `SKILL.md` hold only a name? I'd rather explain my Agent Skill in the body.**

No. That block is the YAML frontmatter, and it requires both `name` and `description`. Each has its own validation rules. The `name` allows up to 64 characters drawn from lowercase letters, numbers and hyphens, with no XML tags and no reserved words. The `description` must be non-empty, no longer than 1,024 characters, and free of XML tags.

```yaml
---
name: sales-reports
description: Summarizes sales pipeline data. Use when the user asks about pipeline.
---
```

The body cannot replace the description. Only these two fields are pre-loaded at startup, and Claude reads `SKILL.md` once the Skill becomes relevant.